**The token response came straight from Anthropic to my server, so I can just decode it and read the user's details, right?**

No, validate first. The Sign in with Claude (beta) token endpoint answers like this:

```json
{
  "access_token": "EXAMPLE_ACCESS_TOKEN",
  "token_type": "Bearer",
  "expires_in": 3600,
  "id_token": "EXAMPLE_ID_TOKEN",
  "scope": "openid email"
}
```

The field that sign-in relies on is `id_token`; `access_token` isn't needed for it. The ID token is a JSON Web Token (JWT), meaning a set of claims (facts about your user) signed by Anthropic. Decoding it shows the claims but checks nothing. Verify the signature with a JWT library and check the required claims (`iss`, `aud`, `exp` and `nonce`) before any claim influences an account lookup.